check-listing-seo is a skill in the SEO Optimize Listing for Etsy plugin in the Claude marketplace. It checks the SEO of one Etsy listing and says what to fix first and why, without rewriting the listing. It is meant for when a seller asks to check, audit, score or review a listing, or asks why it is not found.